**Sample request to the network team, with notes: forward proxy for a Claude Enterprise MCP tunnel**

An operator whose MCP tunnel stack is already running might send this message before routing the stack's outbound connections through the company's HTTP forward proxy. That proxy is a network device or service, separate from the stack's own `mcp-proxy`.

> Hi all. We're pointing our MCP tunnel stack at the forward proxy and need the proxy settings that the tunnel requires. Two requests:
>
> 1. Please set no time limit and no size limit on the tunnel's connection.
> 2. Please don't close our direct route to Anthropic until we confirm that the tunnel client goes through the proxy. We'll reply on this thread.

**On request 1.** Other settings depend on the setup, but this rule applies to every forward proxy, whether or not it intercepts TLS.

**On request 2.** The tunnel client is the component that holds the connection to Anthropic. If it never received the proxy's address, it connects directly, and it drops as soon as the network team or the egress policy shuts that path.

**On what "confirm" means.** The Verify connection checks, which look for `relay authenticated` in the client's log, aren't the evidence to send back. A client that bypasses the proxy passes them too. The evidence is the tunnel client's `doctor` command, which reports how the client reaches Anthropic.

The operator can reply "go ahead" when both `relay.anthropic.com` hostnames show two things in the `doctor` output: a `path` line naming the forward proxy, and an `auth` line starting with `OK`. If one hostname lacks either line, the operator stops, corrects the cause and runs `doctor` again while the direct route stays open.